A redesigned Claude project, in beta on Team and Enterprise plans, uses plan limits faster than a single chat does. Billing depends on where the project was created: a project created from the Chat tab is billed as Cowork, and one created from the Code tab is billed as Claude Code. Anthropic says prices don't change on either plan.